# Why the Claude Buddy bundle takes over the boot flow

On the Cardputer-Adv, an M5Stack board built on the ESP32-S3, the UIFlow 2.0 firmware consults a key named `boot_option` in NVS, the store for such settings. The m5-onboard skill in Anthropic's cwc-makers plugin changes this key, and the reason is Bluetooth Low Energy (BLE).

With the default, `boot_option=1`, UIFlow starts a background Flow-pairing BLE advertisement. The skill states that this wedges the NimBLE controller. User code that later calls `gap_advertise(adv_data=...)` gets OSError(-519) "Memory Capacity Exceeded", and reshaping the payload makes no difference. The device ends up advertising with empty AD fields, and both iOS and the desktop Claude Buddy app filter such a device out. A BLE peripheral on this board therefore requires two things together: `boot_option=2` and a custom `main.py`.

The script `install_apps.py` supplies both. It uploads every `.py` file in a source directory through the MicroPython REPL in paste mode, placing them by location:

| In the source directory | On the device |
|---|---|
| root `*.py` | `/flash/` |
| `apps/*.py` | `/flash/apps/` |

The second folder is the one UIFlow's stock launcher scans. Whenever the bundle includes a root `main.py`, the script also sets `boot_option=2`, which keeps UIFlow's launcher from running. A reboot through `repl_reset` finishes the install.

From then on, the bundle's `main.py` in `/flash/` controls startup. It presents a simple menu over `/flash/apps/` and makes no use of BLE, so the app the user selects finds the controller pristine. The skill warns against regressing the automatic `boot_option=2` setting.